**What happens at tax time if one of my accounting or payment tools won't connect to Claude? Am I stuck?**

No. The tax-season-organizer skill in Anthropic's small-business plugin has a connector query guide that defines a "Desktop / CSV fallback" for this situation. A connector is the link that lets the skill read data directly from a tool. If any connector is unavailable, the skill tells Claude to ask the user for three exports: a profit and loss report (P&L) from their ledger as CSV, a transaction history from PayPal, and a payout report from Stripe. The user uploads those files, and Claude reads the data from the CSVs. The skill covers US federal tax, in a quarterly mode and a year-end mode.